**Exceptions behind a "qualified" retention status**

Three circumstances can cause a prompt or a Claude output to outlast the API response: the model has its own data retention requirements, the law requires it, or it is needed to combat misuse. Otherwise that content isn't stored, and only the JSON schema stays cached, for at most 24 hours after it was last used. These terms describe the qualified zero data retention eligibility of structured outputs on the `/v1/messages` endpoint. Restrictions apply to Covered Models, and tools marked `strict: true` fall under the same terms because they use the same grammar pipeline.